A plain sentence can find tools whose names it never spells out. In the Claude Cookbook's embedding-based tool search example from November 24, 2025, which runs in Python with the `all-MiniLM-L6-v2` embedding model, the query "I need to check the weather" was asked for its top three matches. `get_weather` ranked first at 0.560, `get_forecast` followed at 0.508, and `get_air_quality` came third at 0.401. The function that produced this ranking by meaning was `search_tools`, called with `top_k=3`.